Partway through portal setup, an admin at a benefits-administration vendor finds that a second organization has appeared for customer use. His usual Claude organization is still selected in the Console, and he is unsure where to connect storage.

When the Verification Portal creates or links another organization for customer use during Enterprise Frontier Safeguards (EFS) setup on Claude Platform, the remaining steps belong in that other organization. The admin should select it in the Claude Console and check access there, then connect the bucket and create the workspace if his path calls for them.

A different situation calls for a halt. An organization that processes protected health information (PHI) doesn't get EFS, so if the company's organization processes PHI and the portal offers no other one, the admin stops and asks the Anthropic account team.